# The Retrieve a Message Batch endpoint

In the Claude API's Message Batches API, one endpoint reports on a single existing batch. It is called Retrieve a Message Batch, and a client reaches it with **GET** `/v1/messages/batches/{message_batch_id}`. In the beta form of the API described here, the reply is a `BetaMessageBatch` object, which describes the batch that was asked for.

The path has one variable part. `message_batch_id` is a string holding the ID of the Message Batch, such as `msgbatch_013Zva2CMHLNnXjNJJKqJ2EF`. With that ID, the full path reads `/v1/messages/batches/msgbatch_013Zva2CMHLNnXjNJJKqJ2EF`.

Retrieval is idempotent, meaning that repeating the request has no effect beyond making it once. This property suits the endpoint to polling: a program waiting for a Message Batch to complete can send the same GET request as many times as it needs.

The example response with HTTP status 200 shows ten fields at its top level:

- `id` and `type`, where `type` has the value `"message_batch"`
- five timestamps: `archived_at`, `cancel_initiated_at`, `created_at`, `ended_at` and `expires_at`
- `processing_status` and `request_counts`
- `results_url`

None of these fields contains the results of the batch. The retrieve call describes the batch, and the results take a second step: the client reads the URL from `results_url` in the response and makes a request to it. A typical integration therefore uses two addresses, the batch path for checking completion and the `results_url` value for accessing results.